**Before moving an Excel workbook into Claude's spreadsheet**

A workbook that depends on macros, VBA, Power Query, DAX, or print layout relies on Excel features that the spreadsheet inside Claude doesn't support. It's worth checking for all five before importing. Importing from Excel and exporting to .xlsx are both possible, and Claude for Excel is the product to use if the file must remain in Excel. The built-in spreadsheet with these gaps is Claude Sheets, in beta for Pro, Max, Ultra, Team, and Enterprise plans.